**The `revision` string in an MCP extension's settings object**

`revision` is a string in an extension's settings object that lets Model Context Protocol peers detect a mismatch. Under SEP-3392 (created 2026-09-25), an Experimental or Beta extension that makes a breaking change SHOULD add it or increment it. When `revision` is absent, the initial revision is meant. A peer that receives a `revision` it does not know SHOULD NOT enable the extension.